GetDeploymentRun retrieves a single deployment run by ID in Claude Managed Agents (beta). A deployment run is the record of one trigger attempt, with an ID prefixed `drun_`.

```
GET /v1/deployment_runs/{deployment_run_id}
```

One place to obtain the ID is a webhook: a `deployment_run.*` event carries it as `data.deployment_run_id`. The SDK method is `client.beta.deployment_runs.retrieve` in Python and `client.beta.deploymentRuns.retrieve` in TypeScript.